A sales director prepares each week for one-on-ones with her reps. She needs to look at deals in progress and at the feedback given on reps' calls, and she asks whether a meeting tool connected to Claude covers either subject.

Grain, a meeting capture and transcription product in the Claude marketplace, lists tools for both. Three concern deals:

```
list_all_deals
list_open_deals
fetch_deal
```

Two concern coaching:

```
list_coaching_feedback
fetch_meeting_coaching_feedback
```

The deal group has separate listing tools for all deals and for open deals, plus `fetch_deal` as its fetch tool. The coaching group pairs a listing tool, `list_coaching_feedback`, with `fetch_meeting_coaching_feedback`, whose name ties the feedback to a meeting. For deals still in progress, the matching name is `list_open_deals`. She can add Grain with "Add to Claude" on its marketplace page.